TRY, the Norwegian communications group using Claude Enterprise, envisioned three next steps at the time of Anthropic's case study: deeper integration of Claude with other tools and platforms, custom AI agents for specialized workflows, and exploration of multimodal applications involving text, image and potentially audio. It was also creating AI-powered service offerings for clients, developing educational resources to help clients navigate AI implementation themselves, and expanding AI literacy programs across all teams.